Two packages, `typescript-language-server` and `typescript`, are installed together when a developer sets up the TypeScript language server globally with npm:

```bash
npm install -g typescript-language-server typescript
```

That npm line is the first installation command given in the README for typescript-lsp, the Claude Code plugin from Anthropic's `claude-plugins-official` GitHub repository that provides TypeScript and JavaScript code intelligence such as go-to-definition and find references.